**Does the Code Modernization plugin notice if my local secrets file ended up in git?**

Yes, the `modernize-status` command in Anthropic's Code Modernization plugin includes a secrets hygiene check. It verifies that `analysis/.gitignore` exists and covers `SECRETS.local.md` and `*.local.patch`, using `git check-ignore` in a git repo. If `SECRETS.local.md` exists, two more checks follow:

```
git ls-files --error-unmatch
git log --all --oneline -- <path>
```

The first should fail, which confirms that the file is not tracked. The second should return nothing, which confirms that it was never committed. If the file turns out to be tracked or to appear in history, the command tells Claude to say so prominently and to recommend rotation and history scrubbing.